Box's integration of Anthropic's Skills API followed one principle: change as little as possible. Box already routes all large language model (LLM) requests through a production gateway that handles logging, request counting and access control, and it ran document generation through that same gateway. The team added exactly two data paths, file upload on the way in and file download on the way out. Darryl Sladden, Box's Staff Product Manager for AI, said of the rest: "Everything else: the same file versioning, the same ownership."